A support bot on `claude-opus-5-6` greets a customer, then gets a shipping question. With Claude API message threads (beta), the Python SDK sends the system prompt and history once and only the new question afterward:

```python
client = anthropic.Anthropic()

first = client.beta.messages.create(
    model="claude-opus-5-6",
    max_tokens=1024,
    cache_control={"type": "ephemeral"},
    system="You are a support agent for Acme. Keep replies short.",
    messages=[{"role": "user", "content": "Hi! I have a question about an order."}],
    thread={"type": "create"},
    betas=["message-threads-2026-08-12"],
)

second = client.beta.messages.create(
    model="claude-opus-5-6",
    max_tokens=1024,
    cache_control={"type": "ephemeral"},
    messages=[
        {"role": "user", "content": "How long does standard shipping usually take?"}
    ],
    thread={"type": "continue", "previous_message_id": first.id},
    betas=["message-threads-2026-08-12"],
)
```

That second call, with no `system` or `tools`, is called a continue request.